Daniel leads a platform team and is comparing several Claude Code setups in the GitHub repository anthropics/claude-code-playground. Before he assigns them as reading, he wants to know whether the entries share a common format or whether each author wrote things up in their own way.

According to the repository's `claude-code/README.md`, every entry in the Claude Code setups directory follows two things: the template at `_template/README.md` and the pre-flight checklist. That applies to entries across all five subdirectories, namely `hooks/`, `claude-md/`, `settings/`, `workflows/` and `mods/`. To learn the shared format, Daniel can open `_template/README.md` first and then read the entries against it.

A common template is not an endorsement. The same README states that the entries, from Anthropic's DevRel team, are personal setups shared as-is and not recommendations.